**Q: Changed the collector address for Claude Desktop on 3P and nothing shows up at the new one. What did I miss, and how do I test it?**

Check whether the app has been restarted. Claude Desktop on third-party (3P) reads `otlpEndpoint` (the OpenTelemetry collector's address) and `otlpHeaders` (the routing headers) at launch, so users must restart the app after either one changes.

To test, restart, send a message in the app, and then check the collector's own request logs to confirm that data is arriving. The collector is the place to look because the app won't report the problem: when requests are refused or the collector is unreachable, it drops the affected batches and shows no error, except to a user who sends a rating of a reply.